**Q: HTTP MCP server, static token, Claude Code plugin. Bearer header is the usual way, correct?**

Correct. The authentication reference in the plugin-dev toolkit's mcp-integration skill calls Bearer tokens the most common token-based method for HTTP and WebSocket MCP (Model Context Protocol) servers. Put the `Authorization` header in the server entry and reference an environment variable (the URL here is a placeholder):

```json
{
  "api": {
    "type": "http",
    "url": "https://api.example.com/mcp",
    "headers": {
      "Authorization": "Bearer ${API_TOKEN}"
    }
  }
}
```

The user then supplies the actual value by setting that variable:

```bash
export API_TOKEN="your-secret-token-here"
```